A developer at a recipe-planning startup has spent weeks tuning the instructions for a meal-suggestion agent and is tired of seeing them printed in build logs. She marks the value as sensitive in her Terraform configuration, the text vanishes from the logs, and she assumes it is now saved nowhere on the Terraform side.

Only half of that is true. With the Anthropic Terraform provider (in beta), marking a value as sensitive keeps it out of plan output, the preview of pending changes. State, the record that Terraform keeps of what it manages, still contains the value, and state stores configured values as plain text.

Sensitive marking solves her log problem, but whoever can read the state can still read the prompt. Staying out of both state and plans is what write-only arguments do, such as `token_wo` on an `anthropic_beta_vault_credential`. Agent system prompts are stored in state.